Faster, better decisions by underwriters, leading to more clients served with greater insight, is the goal AIG's chief executive gave for working with Anthropic. He also named growth as a purpose of the collaboration. Peter Zaffino, AIG's CEO, put the expected change this way: "Our partnership with Anthropic will fundamentally transform how we approach underwriting at scale."